Kwame coordinates volunteers for a city arts festival. His home-made task list has names and deadlines, but it never tells him that the stage permit has been stuck for a week or what the volunteer handling it plans to try next.

When he asks Claude in Claude.ai to build a status tracker from his connected tools, Kwame can list the fields he needs for every task:

```
For each task, I need to see:
- Who owns it and what they're working on
- Current status (not started, in progress, blocked, done)
- Any blockers and how long they've been stuck
- Notes from their updates about plans and challenges
```

The third line asks how long each blocker has lasted, which his old list lacked, and the fourth captures what people said about plans and challenges. In the same prompt he names where Claude should look, such as a Slack channel or a Google Drive folder.